Hamid leads customer success at an education software firm. He hears what users want in two places: the messages they send to support and the calls his team holds. He wants the product manager's Claude setup to reach both.

Anthropic's product-management plugin includes an MCP connection, a link from Claude to an outside tool, for each one. Intercom is the user feedback connection, which the README lists for support tickets, feature requests, and user conversations. Fireflies is the meeting transcription connection, listed for meeting notes and discussion context.

A teacher's written request for a grading export would therefore come through Intercom, and notes from a transcribed call would come through Fireflies. The plugin's `/synthesize-research` command synthesizes user research from interviews, surveys, and tickets, and in its example Claude offers to pull from connected sources.